`comment-decision` is a `gap_type` in the gap-surfacer skill of Anthropic's claude-for-legal regulatory-legal plugin. It marks a pending pre-rulemaking choice: an ANPR (advance notice of proposed rulemaking) or NPRM (notice of proposed rulemaking) on which the team is deciding whether to file a comment. For these entries, `due:` holds the comment deadline. The typical reminder comes 21 days before that date, tighter than the 30 days used for compliance gaps, because comment-drafting windows are short.